**Q: Odd ordering problem: on the primary stream I got an error result for a subagent's call before I got the call itself. Should my client still run it?**

No. Don't start a call that already has a result. In Claude Managed Agents with async tools (beta, header `managed-agents-2026-04-01`), when the server closes a subagent's call that waits on you, or you deny it, a copy of the error result also appears on the primary thread's stream. That copy can arrive ahead of the call's own event, which is what you saw. Have your client remember which calls have results and check before starting one.

The copy isn't guaranteed in every case. If the subagent's thread is archived, its call might get no copy on the primary stream.